# Worked example: preparing a Google Cloud project for Claude Code

Priya wants Claude Code to use Claude Sonnet 4.6 through her company's Google Cloud Platform (GCP) project. She first confirms which offering the project uses, because there are two. Hers is Google Cloud's Agent Platform, the Google-managed service once called Vertex AI. Had it been Claude Models on Google Cloud (Anthropic managed), she would have needed that offering's separate Claude Code setup steps.

She then goes through the five prerequisites:

| Prerequisite | Priya's status |
|---|---|
| GCP account with billing enabled | Done |
| Google Cloud SDK (`gcloud`) installed and configured | Done |
| Quota allocated in the desired GCP region | Done |
| Project with the Agent Platform API enabled | Missing |
| Access to the desired Claude models | Missing |

Claude Code's login wizard takes care of the Claude Code side only, so the two missing items are hers to complete in Google Cloud. They need doing once per project.

To enable the API, she runs the two commands that also form the first step of manual setup, putting her own project ID in place of `YOUR-PROJECT-ID`:

```bash
# Set your project ID
gcloud config set project YOUR-PROJECT-ID

# Enable Agent Platform API
gcloud services enable aiplatform.googleapis.com
```

For model access, she opens the Agent Platform Model Garden at `https://console.cloud.google.com/vertex-ai/model-garden` and requests Claude Sonnet 4.6. Once she has access, the GCP side is finished and she can move on to the wizard in Claude Code.